Thinking tokens and text tokens draw on one shared allowance when an advisor model's output is capped in the Claude API's beta advisor tool, and the allowance applies to each advisor call separately. The server also puts a block stating the remaining token budget into the advisor's prompt, which lets the advisor aim its output at the limit. The setting behind this behavior is `max_tokens`, written inside the tool definition:

```json
{"type": "advisor_20260301", "name": "advisor", "model": "claude-opus-5", "max_tokens": 4000}
```